**Q: Claude Opus 5.6 rejected my MCP connector server name. I'm only starting fresh conversations, so is changing it in the server list enough?**

No, there are two places to update. For a new conversation, rename the server in `mcp_servers` and also in `tools`. For example, if you're replacing the rejected name `localhost:8080` with `example-mcp`, the new name goes in both request parameters.

The spelling of those parameters depends on your SDK language:

| Parameter | Java, PHP | C# | Go |
|---|---|---|---|
| `mcp_servers` | `mcpServers` | `McpServers` | `MCPServers` |
| `tools` | `tools` | `Tools` | `Tools` |

Choose a short replacement made of ASCII letters, digits, hyphens, and underscores, which Claude Opus 5.6 accepts. Conversations that are already running need an extra rename in their history.